An internal operations dashboard receives event notifications from Claude Platform at an organization-wide endpoint. The developer is filling in a table of which endpoint fields sit under the company's own encryption key, and he assumed the whole record would.

The record is split. For organization webhooks (beta) under customer-managed encryption keys (CMEK), three fields are encrypted with the customer's key: the endpoint name, the description, and the signing secret. That holds only if the organization's Default Workspace uses a key. Every other field, such as the endpoint URL and the event types, is encrypted with Anthropic's key. To complete his table, he first checks whether the Default Workspace uses a key, lists name, description, and signing secret under it if so, and lists the remaining fields under Anthropic's key.